Everything worked on Tom's laptop, but after he deployed his research chat behind a load balancer, users began seeing a network error just when the finished brief was due.

The Chat SDK × Claude Managed Agents quickstart (anthropics/claude-quickstarts) keeps its `/api/chat` response open for the whole research turn, minutes at a time. To allow that, `src/main.ts` disables Node's own request timeout:

```
requestTimeout: 0
```

The socket inactivity timeout is already off by default. Neither setting governs what sits in front of the server. A reverse proxy or load balancer will reap a quiet response at its own default, often 60 seconds, and the browser then shows a network error. Locally there is nothing in between, so the problem appears only on deployment. Tom's fix is to raise the proxy's idle/read timeout for the `/api/chat` route.